Nobody on the team remembers creating a service account that appears in the token usage report, and it's absent from the organization's own list of service accounts. If the organization runs Claude Managed Agents, there is a likely explanation: some of those sessions have their usage attributed to a service account that Anthropic manages, with an ID shaped like `svac_...`. The legacy Usage and Cost API for Claude Console organizations reports that usage under this Anthropic-managed service account.